**Q: I logged in to the runner host and `env` shows my Bedrock variable. So my Claude Code self-hosted sessions have it?**

That doesn't prove it, because your shell on the host is a different process. Start a session in the environment and ask Claude to run:

```bash
env | grep -E 'CLAUDE_CODE_USE_(BEDROCK|VERTEX)'
```

A line setting `CLAUDE_CODE_USE_BEDROCK` or `CLAUDE_CODE_USE_VERTEX` to `1` means the variable reached the session. No output means neither arrived. If both appear, Claude Code uses Amazon Bedrock rather than Google Cloud's Agent Platform. The command shows configuration, not traffic, so confirm the requests in your cloud account's metrics or request logs. Self-hosted environments are in public beta on Team and Enterprise plans.